# Annotated commit history: connecting an agent to an MCP server with Terraform

Five commits from a repository that uses the Anthropic Terraform provider, each with the reason behind it. The repository manages an agent, a skill and an `anthropic_beta_vault_credential`, which holds the secret that the agent needs for its MCP server.

**1. "Commit the Terraform lock file"**
The provider generally follows Semantic Versioning 2.0.0, but a minor version can carry backward-incompatible changes. It's also in beta, so resource types and arguments can change in ways that require configuration edits. With the lock file committed, the team picks the moment to take a new release.

**2. "Use one URL for the credential and the agent"**
The API pairs a vault credential with an agent's MCP server by URL and nothing else. This commit makes the credential's `mcp_server_url` the same URL as the one in the agent's `mcp_servers` entry.

**3. "Rotate the MCP token"**
The credential's secret sits in `token_wo`, a write-only argument that is sent to the API and never saved in state or plans. The diff changes its companion, `token_wo_version`, which is how a new value gets sent. Every write-only argument has such a `_wo_version` partner.

**4. "Load skill files from disk"**
The `file` blocks of `anthropic_skill` now use `source`, a path on disk, in place of inline `content`. State keeps a hash for each of those files, not the text.

**5. "Switch to OAuth for the MCP server"**
The service turned out to support OAuth. Where that's the case, an `mcp_oauth` credential with a refresh token is the preferred choice over a long-lived static token, so the static credential was retired.